**Experienced with agents, new to Claude: what are the side effects of shrinking context mid-loop?**

When bulky results accumulate over a long loop, the Claude API gives you server-side context editing and server-side compaction, or you can prune client-side at natural boundaries in the task.

All three share one cost: each edit breaks the prompt cache from the edited point onward. None is worthwhile if the loop is short or the cleared content is still needed.

The client-side prune has an extra hazard. On models that run the preserved-thinking check, editing earlier turns from your own code also invalidates the thinking that came later. Gate the prune on whether the model in use runs that check instead of applying it to every model.